# How the MCP Registry Working Group Defines a Dependable Catalog

The official MCP Registry is an open catalog and API for publicly available Model Context Protocol (MCP) servers, hosted at `registry.modelcontextprotocol.io`. The Registry Working Group (WG) builds and maintains it so that clients, sub-registries and end users can discover, evaluate and install servers with confidence. The group's charter lists success criteria, which are goals that the group measures itself against. Three of them describe the quality of the catalog itself.

**Availability.** The charter asks for registry uptime of 99.9% or higher, and it pairs that number with automated monitoring and alerting. Uptime, monitoring and incident response for the hosted service all fall within the group's scope.

**Consistency.** Servers are described in `server.json`, a standardized format that covers a server's identity, packages, runtime configuration and capabilities. A separate group, the Server Card WG, owns the Server Card format and its discovery mechanism, and the two groups coordinate to keep Server Card a coherent subset of `server.json`. The Registry WG counts itself successful on this point when the `server.json` schema and the Server Card format are aligned with no unintentional divergence.

**Coverage.** The third goal is reached when the majority of popular, publicly available MCP servers have been published to the registry. The wording is bounded in three ways: it concerns a majority rather than all servers, it concerns popular ones, and it concerns servers that are publicly available.

Publishing here refers to metadata. The registry is a metadata catalog and not a package registry, so hosting, distributing or executing server code or binaries is outside the group's scope.